**Claude Code's full-disk login error when the disk shows free space**

`Could not refresh your login: the disk that holds the Claude Code config directory (~/.claude by default), or your disk quota on it, is full` can appear even when the disk reports free space. Running out of disk quota or of inodes triggers the same message. Delete your own files on that disk. If the message returns, remove many small files rather than a few large ones, because each file takes one inode whatever its size.